**Q: I'm in HR, not legal. Am I right that the termination-review skill in Anthropic's employment-legal plugin gives me nothing at all until a lawyer has looked at the case?**

Not quite. When your configured Role is Non-lawyer, the termination-review skill instructs Claude to ask, "Have you reviewed this termination with an attorney?" If you answer yes, it proceeds. If you answer no, it gives you a brief to bring to an attorney. The thing it withholds is the clearance itself: the skill says not to produce a "Clear to proceed" output past this gate without an explicit yes. A document marked DRAFT and flagged for attorney review is still allowed, so you can leave with a draft and a brief even before the consultation.